In a `clear_tool_uses_20250919` edit, `keep` is a count of tool use/result pairs, meaning a tool call by Claude together with its result. Claude API context editing (beta header `context-management-2025-06-27`) preserves that many of the most recent pairs after clearing, and it removes the oldest tool interactions first. The default is 3 tool uses. The following edit raises the count to 5:

```json
{
  "type": "clear_tool_uses_20250919",
  "keep": {"type": "tool_uses", "value": 5}
}
```